**I assumed I'd have to set some mode switch to tell Claude Code Action whether it's replying to people or running an automated job. Is that right?**

No. Claude Code Action has a feature called intelligent mode detection, which picks the appropriate execution mode automatically from your workflow context, with no configuration needed. The action works out when to activate in three kinds of situation: when it is responding to an @claude mention, when it is responding to an issue assignment, and when it is executing an automation task with an explicit prompt. You write the workflow for the situation you have, and the action selects the mode that fits it.